A hobbyist who tinkers with Claude Code plugins asks Claude to look through the files of an installed plugin. The plugin's directory contains its own folder of skills. He remembers those skills becoming available whenever Claude worked in there, and now they do not.

Claude Code 2.1.321 changed nested skill loading, meaning the loading of `.claude/skills` folders that sit inside other directories. After the change, `.claude/skills` folders inside `~/.claude/plugins` no longer load when Claude works on files there. The files he pointed Claude at are under `~/.claude/plugins`, so the nested folder falls under this rule. Nothing is broken in his plugin: having Claude work on files in that directory simply does not load a `.claude/skills` folder found within it, starting with version 2.1.321.